Volunteers at a food bank use a small asynchronous service that asks Claude to draft shift announcements. The person upgrading it from the 0.x `anthropic` Python SDK to 1.x has a `pyproject.toml`, a lockfile and a long dependency list, and wonders which lines matter.

Two kinds of pin need review. The first is every `anthropic` entry in manifests and lockfiles. The second is any `httpx-aiohttp` entry, which may also be spelled `httpx_aiohttp`.

The `anthropic` requirement is rewritten in the file's existing style, such as `anthropic>=1,<2` for a range, once a published 1.x release is confirmed with `pip index versions anthropic`. The lockfile is then regenerated with the project's own tool, for example `uv lock`. If `httpx-aiohttp` was pinned only to make `DefaultAioHttpClient()` work, it can be removed, because the aiohttp transport ships inside SDK 1.x.